Each session gets its own sandbox pod in a Kubernetes install of self-hosted Claude Managed Agents, and the agent's shell and file tools are run there by a worker. Pods are handed out by a dispatcher, which learns about new work by polling the server. To look at any of this on the cluster, go to the namespace `cma`. The Helm chart that runs the dispatcher and these pods is `cma-sandboxes`.